A finance student is modeling a manufacturer that owns factories and has bought other businesses. She is unsure how to show long-lived assets: one number for equipment, or several, and where goodwill goes.

The initiating-coverage skill in Anthropic's anthropics/financial-services repository (equity-research plugin) lays this out in its Step 6 balance sheet template. Property, plant and equipment (PP&E) takes three rows: gross PP&E, accumulated depreciation shown as a negative in parentheses, and net PP&E. Intangible assets, goodwill and other non-current assets follow.

```
Non-Current Assets:
  PP&E, gross           XX
  Accumulated Depr.     (XX)
  PP&E, net             XX
  Intangible assets     XX
  Goodwill              XX
  Other non-current     XX
Total Non-Current       XX

TOTAL ASSETS            XX
```

After the Total Non-Current row, the template closes the asset side with TOTAL ASSETS.